# Porting guide: thread calls from curl scripts to the Python SDK

Shell scripts that manage a Claude Managed Agents multiagent session (beta) translate directly to `client.beta.sessions.threads.*` in the Python SDK, which sets the `managed-agents-2026-04-01` beta header automatically. A thread is one agent's isolated event stream inside the session.

**Argument order.** The URL puts the session first, as in `GET /v1/sessions/{sid}/threads/{tid}`. The Python methods that address a single thread reverse this: the thread ID comes first and the session follows as a keyword. Only `.list` takes the session ID alone.

```python
threads = client.beta.sessions.threads

threads.list(session_id)                                 # GET  .../threads
threads.retrieve(thread_id, session_id=session_id)       # GET  .../threads/{tid}
threads.archive(thread_id, session_id=session_id)        # POST .../threads/{tid}/archive
threads.events.list(thread_id, session_id=session_id)    # GET  .../threads/{tid}/events
threads.events.stream(thread_id, session_id=session_id)  # GET  .../threads/{tid}/stream
```

Each path above begins with `/v1/sessions/{sid}`.

**Listing.** The result contains the primary thread (the coordinator's session-level stream) along with the subagents. Recognize it by its null `parent_thread_id`. A non-null `workflow_run_id` marks a thread that a dynamic workflow run owns; every other thread has null there.

**Archiving.** Keep any cleanup step from the old script. A session allows 25 child threads, and one that has gone idle holds its slot until it is archived. Advisor threads and workflow-run threads are outside that count.

**Streaming.** A curl session could be stopped by hand, but ported code needs an exit condition. When watching one subagent live through `.events.stream`, leave the loop at `session.thread_status_idle`, then examine that event's `stop_reason` the same way you examine it on the session-level idle event.